Operators who customized the `x-server-mounts` list of a Docker Compose self-hosted Claude Managed Agents stack have an extra step when handing the server its token signing key for agent identity. The setup removes `volumes: *server_mounts` from the `cma-server` service in `docker-compose.yml` and uncomments the `volumes:` block beneath it, so the service stops reading the list and those customizations must be repeated in the block. The key directory also needs these commands:

```bash
# Only if the archive has a compose directory
mv agent-identity compose/agent-identity
# Where agent-identity now lives; skip on Docker Desktop for macOS or rootless Docker
sudo chown -R root:root agent-identity
```